Which teams need to hear about this? A newsroom's platform engineer holds a notice that bucket `estrg_01SDCCSbTxrXDpWc1phhtcfK` is failing, and the hand-kept spreadsheet mapping buckets to desks is months out of date.

The notice is the `external_storage.failed` organization webhook event (beta, Claude API). It names the customer-owned storage bucket in `data.id` but doesn't say which workspaces use it. The Admin API's workspace list supplies that mapping in two steps:

1. List the organization's workspaces with `include_default=true`.
2. In the results, look for the bucket's ID in the `external_storage_id` fields under `inference_data_privacy`.

Each workspace where that `estrg_` ID appears is one that the failure affects. The list request needs the `anthropic-beta: efs-2026-10-01` header. Running these two steps inside the alert job lets the engineer retire the spreadsheet.